**The model and `effort` ladder for the Claude API**

A model and `effort` ladder is a procedure for finding the cheapest Claude configuration that still clears a quality bar. `effort` is the Claude API parameter that scales thinking and tool-use tokens, and an eval is a test set that scores quality. Start on the baseline model and lower `effort` one step at a time, running the eval at each step. If the eval still passes at `low`, drop one model tier, reset `effort` to `high`, and repeat. Haiku 4.5 takes no `effort` parameter.